**What does the overview page from Anthropic's launch-your-agent skill look like? Is it a dashboard I can control the agent from?**

It describes the agent but doesn't operate it. The CLAUDE.md project file of the anthropics/launch-your-agent repository calls the page "describe-only but styled as a live schema". `launch-your-agent` is a Claude Code skill that helps a technical founder build an agent on Claude Managed Agents, and its overview page is drawn as a warm-light schematic. The flow runs from a trigger, to the worker inside its environment, to the output and grading nodes. A run-log lane and a version rail complete the layout. The project file chose this schematic over a set of doc cards.